**Skipping the requested model on later turns**

A Claude API conversation that fell back once can have its following turns answered by the fallback model without the requested model running or being billed. For this to happen, the later requests must still set `fallbacks`, and the answering model takes the settings defined in its own entry there. The behavior starts after a fallback model answers, works on a best-effort basis, and is called sticky routing, a part of the server-side fallback beta.